**Self-test: five recall cards on Claude Platform resources**

Cover each answer, respond from memory, then compare. Claude Platform here means the Claude API, its SDKs and its tools.

**Card 1.** How many learning resources does the Claude Platform documentation list, and what are they?
*Answer:* There are five. They are Quickstarts, Courses, the Claude Cookbook, the use case guides and the Glossary.

**Card 2.** A developer types `github.com/anthropics/` and wants the repository of deployable applications built with the Claude API. What completes the address?
*Answer:* The missing part is `claude-quickstarts`. The full repository name is anthropics/claude-quickstarts, and it is the home of the Quickstarts.

**Card 3.** During a design meeting, two engineers disagree about what a language-model term means. Which of the five learning resources should they consult?
*Answer:* They should open the Glossary, at https://platform.claude.com/docs/en/about-claude/glossary. It collects key terms and concepts for working with Claude and with language models.

**Card 4.** What is served at https://platform.claude.com/llms.txt?
*Answer:* That address serves llms.txt, an index of the Claude Platform documentation that is optimized for large language models (LLMs).

**Card 5.** Is llms.txt one of the five learning resources?
*Answer:* It is not. It belongs to a separate group, the resources for AI ingestion, which are meant for models to read. The five learning resources are those named on Card 1.

A frequent slip on Card 3 is answering llms.txt because its name mentions LLMs. Definitions of terms are in the Glossary, whereas llms.txt is a documentation index.